**`the CMA_MAIL__PASSWORD environment variable is set and mail.username is not`**

A self-hosted Claude Managed Agents server writes this line to its log when it finds a mail password in the `CMA_MAIL__PASSWORD` environment variable but no value for the `mail.username` setting. Because it's a mail error, `check-mail` reports it too. Add `mail.username` so that the password has a matching user, or remove the variable from the environment. Then restart the server.